**Q: Claude-for-manufacturing consolidated dataset: what does everything join to?**

Five anchor tabs carry the join in the workbook that `data-consolidate` emits. `parts` has one row per part, keyed on part number, with description, standard cost and UOM (unit of measure). `production_work_orders` has one row per production work order, keyed on its number. `sales_orders` has one row per sales order line, keyed on sales order number, with customer, part, qty, promised date and price. `lots` has one row per lot or batch, keyed on lot number. `assets` has one row per machine, keyed on asset ID, with location. Every other input counts as an entity too, so it gets a tab of its own and is not folded onto an anchor.